**The Claude Platform on AWS endpoint**

Claude Platform on AWS receives API requests at this endpoint:

```text
aws-external-anthropic.{region}.api.aws
```

Replace `{region}` with your workspace's AWS region. The hostname resolves to AWS IP address ranges. Anthropic's inbound IP addresses, which networks otherwise connect to for the Claude API, therefore don't apply to API requests made on this platform.